**I lost the token I saved in a vault. Can I fetch it back with a GET on the credential? Using Claude Models on Google Cloud (Anthropic managed).**

No. Claude Models on Google Cloud (Anthropic managed) never returns a credential's secret fields, so moving from Viewer to a higher role won't bring the value back. What you can do is list a vault's credentials or read one, without the secrets:

```
GET /v1/vaults/{vault_id}/credentials
GET /v1/vaults/{vault_id}/credentials/{credential_id}
```

Both routes need the Google Cloud IAM permission `vaults.get`. It's part of `roles/claude.viewer` as well as `roles/claude.user` and `roles/claude.admin`, so even a Viewer can see which credentials a vault holds. Changing a credential or creating a new one requires `vaults.update`, which only the User and Admin roles include.